Laura Liibbe of the National Domestic Workers Alliance (NDWA) was asked by Anthropic what nonprofits deploying AI underestimate, and she singled out evaluation. "There's so much work to make it verifiably trustworthy," she said. "Evaluating your AI platform’s quality is so important. It can feel like an afterthought, and it needs to be central." Liibbe is senior director of product at NDWA, which built its worker support tool Ask Aya on Claude.